**I'm new to the Product Counsel Plugin and I'm wondering what to do if a review comes back and just doesn't sound like how we'd call it. Does that mean setup went wrong and I should start over?**

Usually not. The closing note of the `cold-start-interview` skill in Anthropic's product-legal plugin (the Product Counsel Plugin, in the claude-for-legal repository) addresses this case directly: "When a skill's output feels off, that's usually a position to tune. The output will tell you which one." The positions live in your practice profile, the configuration file the setup interview writes to record things like risk calibration and escalation. So the note points you toward adjusting the specific position that the output identifies. It says "usually," so a mistuned position is the likely cause and not a guaranteed one.